A school district's Slack admin clicked **Add to Slack** for the Claude app and was stopped by the words **Unapproved permissions requested**. He had approved this app himself months earlier, and he starts searching Claude's channel replies for an explanation.

The text comes from Slack, not from Claude, so there is no Claude reply to find. Anyone setting up Claude Tag may meet it in either of two places. One is the consent screen that follows **Add to Slack**, where it shows even for a workspace admin who approved the Claude app before. The other applies to workspaces that require admin approval for apps: it appears as the pending status on the Claude entry under **Settings & administration** → **Manage apps** → **App requests**. A Slack workspace admin clears it by approving the updated permissions.